# Reference: tool runner compaction names in each Claude SDK language

The Claude SDKs' tool runner can issue an on-demand compaction request (beta `compact-2026-09-04`), which asks Claude for a summary block that replaces the conversation so far. The names differ by language, starting with the runner method that schedules the request:

| Language | Method |
| --- | --- |
| Python | `compact_before_next_turn()` |
| Ruby | `compact_before_next_turn` |
| TypeScript, Java, PHP | `compactBeforeNextTurn()` |
| C#, Go | `CompactBeforeNextTurn()` |

After the call, the runner waits for the current turn and its tool calls to complete, sends the request, and adopts the returned message as its history. It supplies no beta of its own, so the beta must be present when the runner is created.

The request is assembled from the runner's parameters, and three groups get particular treatment:

| API field | Java, PHP | C#, Go | On the compaction request |
| --- | --- | --- | --- |
| `context_management` | `contextManagement` | `ContextManagement` | Omitted |
| `stop_sequences` | `stopSequences` | `StopSequences` | Omitted |
| `output_config.format` | `outputConfig.format` | `OutputConfig.Format` | Omitted |
| `tool_choice` of type `any` or `tool` | `toolChoice` | `ToolChoice` | Omitted |
| `output_config.task_budget.remaining` | `outputConfig.taskBudget.remaining` | `OutputConfig.TaskBudget.Remaining` | Must be unset |

**Context management.** While this field holds a compaction edit, the runner cannot compact on demand. Each runner should use a single kind of compaction.

**Output controls.** The API rejects these three on a summarization call, so the runner drops them there and restores them on the requests that follow. A 400 caused by one of them on the compaction request calls for upgrading to the latest SDK version.

**Task budget.** Nothing is stripped here, because the budget is sent unchanged. If `remaining` has a value, the compaction request returns a 400.